**Deploying the Managed Agents MCP server to Fly, Railway, Render or Cloud Run**

Fly, Railway, Render and Cloud Run are the hosts named for putting the HTTP path of the TypeScript MCP server for Claude Managed Agents online. Anyone browsing that quickstart in anthropics/claude-quickstarts will find `bun.lock` checked in, and this is deliberate: the container build installs from it with `--frozen-lockfile`, so the file has to be present. The file that defines this build for all four hosts is the quickstart's `Dockerfile`.